A food bank's volunteer developer set the background worker to kill any job at exactly two minutes. Its pre-connection check of a big Claude Enterprise plugin repository sometimes dies at that mark and leaves no result.

A marketplace validation in the Plugins API, through `validate_repository` or `validate_archive`, can itself run for up to 120 seconds. A client cutoff at 120 seconds leaves no margin for the answer to arrive, so the timeout belongs well over 120 seconds.

With enough room, a slow run still ends in a report. A validation that did not complete within 120 seconds comes back with this code:

```python
client = anthropic.Anthropic()

report = client.organization.plugin_marketplaces.validate_repository(
    repository_url="https://github.com/example-org/claude-plugins",
)
if report.manifest_error_code == "marketplace_validate_deadline_exceeded":
    print("Validation did not finish in 120 seconds")
```

The Python check above lets the worker tell an unfinished validation apart from a malformed `marketplace.json`.